`validate-hook-schema.sh`, from the hook-development skill of the plugin-dev toolkit for Claude Code, runs seven checks on a `hooks.json` configuration file. It confirms that the JSON syntax is valid, that required fields are present, that hook event names are valid, and that hook types are proper ones (command or prompt). It also checks that timeout values fall in valid ranges, detects hardcoded paths, and checks prompt hook event compatibility.

```bash
./validate-hook-schema.sh path/to/hooks.json
```